Priya is building a tutoring app for phones in React Native and wants live video lessons inside it. She has never wired up video before and needs to know what happens first, what happens last, and what fits in between.

The Zoom plugin, a partner-built Claude plugin in Anthropic's knowledge-work-plugins GitHub repository, covers this in its video-sdk skill. A lifecycle workflow page there recommends six steps for React Native integrations of the Zoom Video SDK:

1. Initialize the provider/SDK config.
2. Register SDK event listeners.
3. Join the session using a backend-signed JWT token.
4. Drive media and features via helpers.
5. React to event callbacks for UI and session state.
6. Leave the session and clean up SDK resources.

With that list, Priya can plan her lesson screen as setup, joining, in-session behavior, and teardown.